Usage credits that a Claude subscriber has purchased are not refunded when a Pro, Max, or Ultra subscription is cancelled. The credit balance remains on the account after cancellation. Spending it requires an active paid plan, though, so the credits can't be used once the cancelled subscription has ended and the account has no paid plan.